**A served plugin disappears with no new upload**

No one has uploaded a build or changed the served version, yet a plugin is now withheld from members of a Claude Enterprise organization. This can happen when the served version had a failed content scan that someone allowed in claude.ai, and the version then stopped being allowed. From that point, the Plugins API reports the verdict of the most recent scan that completed. A verdict of `fail` or `unknown` keeps the served version away from members. To confirm the verdict, read the `assessment` in the version's `content_scan`.